# Briefing: How the Sample Action Skills Are Written

**Subject:** three sample skills in the templates of the create-cowork-plugin skill, from Anthropic's knowledge-work-plugins repository.

**Common format.** A skill in these templates is a `SKILL.md` file in two parts. At the top is YAML frontmatter with a `name` and a `description`; the description states when to use the skill and quotes trigger phrases, meaning words a user might say. Below it, the Markdown body gives the instructions or reference knowledge. One of the samples opens this way:

```yaml
---
name: fix-lint
description: >
  Auto-fix linting issues in changed files. Use when the user asks to
  "fix lint errors", "clean up linting", or "auto-fix my lint issues".
---
```

**`meeting-notes`.** One trigger phrase is "summarize this meeting". Claude reads the user's transcript and writes Attendees, a Summary of 2-3 sentences, numbered Key Decisions, an Action Items table (Owner, Task, Due Date) and Open Questions. The skill ends in a new file, named after the transcript with `-notes` added.

**`review-changes`.** This skill belongs to the `code-quality` sample plugin and lists "review my changes" among its phrases. It starts from `git diff --name-only`. For every changed file, Claude reads it, compares it with the `coding-standards` skill, identifies potential bugs or anti-patterns and flags any security concerns. The skill ends in a summary of file path, severity (Error, Warning, Info), description and suggested fix.

**`fix-lint`.** Also in `code-quality`, this skill starts from `npm run lint -- --format json 2>&1`. Claude applies auto-fixable fixes directly, follows project conventions for manual fixes and leaves alone anything that needs architectural changes. The skill ends by running the linter again to confirm clean output.